**`anthropic::ErrorEvent::from` for errored batch results (Rust)**

`anthropic::ErrorEvent::from(&result.error)` converts the error inside a failed batch result into an `ErrorEvent`, and calling `.kind()` on that value yields the error kind. In the Claude API Rust SDK this applies to `MessageBatchResult::Errored(result)`, the variant the Message Batches API result stream uses for a request that errored.

```rust
if let MessageBatchResult::Errored(result) = line.result {
    let event = anthropic::ErrorEvent::from(&result.error);
    eprintln!("{:?}", event.kind());
}
```